To find, create or get an overview of an eDiscovery project, Claude has `list_projects`, `create_project` and `get_project_overview`. Listings of custodians, sources and fields come from `list_custodians_and_sources` and `list_fields`. File and folder work uses `browse_files`, `manage_files`, `manage_folders` and `delete_file`. All nine tools appear in the Epiq Discover listing in the Claude marketplace, which connects Claude to the Epiq Discover platform.